# Bug retrospective: three ways a travel chatbot broke its Claude API tool history

This illustrative retrospective follows a team that wrote its own handling for client tools, the tools that an application runs when Claude returns `tool_use` blocks and answers with `tool_result` blocks.

**Bug 1: queued chat messages.** Users kept typing while a flight search ran, and the app appended each line to the history as its own message. Those messages landed between the assistant's tool use message and the user message with the results. The Claude API allows nothing in that position, because results must come immediately after the calls that they answer. The fix held typed lines back until the results were in place. For async tools the rule covers a call's first `tool_result` block, and later blocks for that call travel in later messages.

**Bug 2: a prefix.** A second version merged the typed line into the results message but put it at the front, which causes a 400 error. All `tool_result` blocks lead the content array, and text goes after the last of them. This order is correct when the assistant turn calls only client tools:

```json
{
  "role": "user",
  "content": [
    { "type": "tool_result", "tool_use_id": "toolu_01", "content": "3 flights found" },
    { "type": "text", "text": "Morning departures only, please." }
  ]
}
```

If a server tool call from that turn still lacks a result block, the text must be left out altogether.

**Bug 3: swallowed exceptions.** When a hotel lookup threw an error, the handler skipped it and sent two results for three calls. Every `tool_use` block needs its own `tool_result`, failed or not, so the handler now returns the failure with `is_error` set to `true`.

The team's runbook gained one line: an error such as "tool_use ids were found without tool_result blocks immediately after" means checking that the tool results are formatted correctly.